The latest `ant` CLI is the version to use when you call Claude Models on Google Cloud (Anthropic managed) from the command line in place of an SDK. A version without support for this offering ignores the `ANTHROPIC_GOOGLE_CLOUD_*` environment variables, such as these two:

```bash
export ANTHROPIC_GOOGLE_CLOUD_PROJECT="my-project-id"
export ANTHROPIC_GOOGLE_CLOUD_WORKSPACE_ID="wrkspc_01AbCdEf23GhIj"
```

With the variables ignored, one of two things happens. The CLI sends the request to the Claude API with any other credential you've set up, or it fails with an authentication error. Install or update the CLI before the first request.